After an API spec update, Priyanka, a maintainer on call for a failing build, finds a red test in the Anthropic TypeScript SDK that checks no behavior at all. It only complains that two lists of names differ, and she wonders whether it is worth keeping.

The `CLAUDE.md` of anthropics/anthropic-sdk-typescript calls this a tripwire test. It asserts no behavior. It compares a hand-written list with the generated type the list was derived from, and it fails when the spec changes one without the other. Its failure message or comment names the hand-written code to update, which tells Priyanka where to go.

The compiler or type checker can serve as the tripwire, so a list it already checks against the generated type needs no test. The guide treats tripwires as a stopgap: the goal is for the generator to emit anything that depends on generated output, and each tripwire goes away once it does.